So that MCP servers work correctly when Claude Code runs in a GitHub Actions workflow, the Claude Code Base Action fixes one setting on every run. A workflow can pass options such as `model`, `env`, `permissions` and `hooks` through the `settings` input of `anthropics/claude-code-base-action`, but this particular value comes from the action and is always `true`. Its name is `enableAllProjectMcpServers`.